When an evaluation of a Claude API application produces a startling result, the likelier explanation is a bug in the eval itself. Treating the number as a discovery about the model can cost days of investigation into a difference that does not exist. The cheaper route is to examine the eval before drawing conclusions from it: about an hour of checking at the outset routinely prevents that lost time. This early review is the eval health audit.